Knowing one spelling of a Claude client setting in Java tells you the other. The environment variable `ANTHROPIC_BASE_URL` corresponds to the system property `anthropic.baseUrl`, `ANTHROPIC_AUTH_TOKEN` to `anthropic.authToken`, and `ANTHROPIC_API_KEY` to `anthropic.apiKey`. For the key and the token, prefer the environment variable over a `-D` flag, because other users of the same computer might be able to read the command line. All six names are picked up by the Anthropic Java SDK's `AnthropicOkHttpClient.fromEnv()`.